**Code review: a shell profile that breaks Claude Code sign-in and Remote Control**

A teammate's `~/.zshrc` contains these lines:

```bash
export ANTHROPIC_API_KEY=...
export ANTHROPIC_BASE_URL=https://gateway.example.com
```

They report two Claude Code errors, and each line explains one.

**Comment on line 1.** Your organization's Console admin disabled API key authentication, which is why you see `Your organization has disabled API key authentication`. Running `/login` did nothing because an environment variable outranks `/login`, as does the `apiKeyHelper` setting. Delete this export, and check any `.env` file too. Unset the variable in the current shell, relaunch `claude`, run `/login` with your claude.ai account, and use `/status` to verify that the subscription is the active credential. Had the message named `apiKeyHelper`, the edit would be removing that setting from `settings.json`.

**Comment on line 2.** The Remote Control feature needs a session that talks directly to the Anthropic API. Otherwise Claude Code prints `Remote Control is only available when using Claude via api.anthropic.com.` A base URL on any other host, such as an LLM gateway or proxy, triggers it, and a claude.ai sign-in doesn't change that. You said this worked earlier: before v2.1.196, a custom base URL didn't block Remote Control. Since v2.1.219 a second sentence in the message says what rerouted the session; earlier versions printed only the first.

**Requested change.** Remove both exports, then run:

```bash
unset ANTHROPIC_API_KEY
unset ANTHROPIC_BASE_URL
claude
```

If you still need the gateway, start Remote Control from a separate session that reaches the Anthropic API directly. Should the error name a variable that your shell doesn't set, inspect the `env` key in your settings files, which applies variables to every session.